An online course provider gives every subject department its own tool server, all reachable by Claude over one shared connection. The list stands at 99 entries. The next department's server needs two: one for the server and one for its sign-in service. The developer assumes that sign-in entries are free.

They aren't. A Claude Enterprise MCP tunnel supports at most 100 routes, and every route counts, including any for an OAuth authorization server. This change would bring the total to 101.

Going over affects more than the newest entry. Above 100 routes, the tunnel stack's tunnel client can't connect, and none of its routes work, so every department would lose access. The developer needs to remove an unused route first and keep the total, OAuth routes included, at 100 or fewer.